**Q: Quick one: are `Model`, `ContentBlock` and the message param classes scattered over several namespaces in Anthropic's C# SDK?**

No, the non-beta ones share a namespace. `Model`, `Speed`, `ContentBlock`, `TextBlock`, `UserMessageParam` and `AssistantMessageParam` are all request/response types in `Anthropic.Models.Messages`, the set used with `client.Messages.*`.

```csharp
using Anthropic.Models.Messages;
```

`Speed` needs a little attention. Besides the non-beta type above, it has a beta-endpoint equivalent with the same name in `Anthropic.Models.Beta.Messages`, which goes with `client.Beta.Messages.*`. In a file that imports both namespaces, write the full name, `Anthropic.Models.Messages.Speed` or `Anthropic.Models.Beta.Messages.Speed`, according to the client path you are calling.